**Legacy ZDR stores nothing, which sounds strictly better than EFS. Why would anyone choose Enterprise Frontier Safeguards over it?**

The main reason is model access. A Legacy Zero Data Retention (ZDR) arrangement comes with limited model and capability access, and it has no automated safety monitoring. Enterprise Frontier Safeguards (EFS), a beta ZDR offering for eligible organizations, gives access to Claude's most capable models, such as Claude Fable 5.2, and Anthropic runs automated safety monitoring on the traffic. Under EFS, Anthropic still retains no prompts or responses; the Sealed Safety Data (encrypted prompts, responses, and model reasoning) is written to your own bucket. Pick EFS when you want the most capable models and need that Sealed Safety Data to stay in your cloud account.